# Showing formatted content in a Claude Code mod

A Claude Code mod builds its interface from elements, which are JavaScript functions that the mod gets from `$.ui.resolve(e)` inside a `ui.render` hook. Three of them display content that already has a shape of its own: `Markdown`, `Link` and `Code`.

`Markdown` gives text the same formatting that Claude's replies have, so it fits content that was written in Markdown to begin with, such as release notes. The string belongs in the `text` prop. `Text` takes its string in `children`, but `Markdown` does not:

```javascript
Markdown({
  text: '## Release notes\n\nThis build has **two** fixes and one `flag`:\n\n- Faster start\n- Fewer prompts\n\n> Quoted text',
})
```

On screen, the heading turns bold and loses its `#` marks. The inline code `flag` appears in color with no backticks around it, and the quote is italic with a bar along its left side.

`Link` takes an `href` and a `label`:

```javascript
Link({ href: 'https://code.claude.com/docs', label: 'Claude Code docs' })
```

The terminal prints the label first and then the URL as text. A click may or may not open the address, because that depends on the terminal the user runs.

`Code` draws either source text or a diff. Source text gets Claude Code's own syntax colors, and the user's theme supplies those colors. The VS Code extension is an exception: there, `Code` shows its `source` as plain text, with no colors, no line numbers and no diff shading.